The Wingspan plugin for Claude, which works with contractors and payments in Wingspan, includes eight named components alongside its connector. They are checking-payments, connect, creating-draft-payables, finding-contractors, onboarding-contractors, outstanding, troubleshooting-connection and using-wingspan-tools. Each has its own description in the Claude marketplace listing that says what it does.